**Decision priority among Claude Agent SDK `PreToolUse` hooks**

Decision priority settles what happens when several Claude Agent SDK `PreToolUse` hooks, callbacks that run when a tool call is requested, return different `permissionDecision` values. `deny` ranks first and takes priority over `defer`. `defer` takes priority over `ask`, and `ask` takes priority over `allow`. If one hook returns `allow` and another returns `ask` for the same call, `ask` applies. The order holds in both the Python and TypeScript SDKs.